**Timeline exercise: one lost create, three possible endings**

A script sends a Create a plugin request to the Claude Plugins API at 14:02:10 by its own clock. The connection drops, and no response arrives. The script resends the same create, because a marketplace normally allows only one plugin per name and the reply therefore shows what happened. Decide what to do in each ending.

*Ending A: the resend succeeds.* The name was free, so the 14:02:10 attempt almost certainly stored nothing. Use the plugin in this response.

*Ending B: `409 plugin_name_taken` with a `details.plugin_id`.* The script gets that plugin. Its `created_by` is an `api_actor` with the script's own `api_key_id`, which makes it yours, and `created_at` reads 14:02:08. Going on with the plugin requires two things: that it is yours, and that `created_at` is not earlier than the first attempt. The timestamp looks two seconds too early, but it comes from the server's clock, while 14:02:10 came from the script's. The comparison has to allow for a difference between those clocks. With an allowance larger than two seconds, both conditions hold and the script continues with this plugin.

*Ending C: the same `409`, but `created_at` is three weeks old.* The plugin might come from the same key, yet it existed long before this attempt, so the lost request did not create it. The script must not go on with it. The case belongs to the general handling of `plugin_name_taken` in the Plugins API's error responses.

Two variations end the same way as C: a `409 plugin_name_taken` that has no `details.plugin_id`, and a named plugin that is not yours.